**Memo to a new teammate: check compaction support before changing model versions**

You asked why the ticket to move our research agent from Claude Opus 5.5 to Claude Opus 5.6 is on hold. The agent runs on Microsoft Foundry (hosted on Azure) and relies on on-demand compaction, meaning our code chooses when Claude summarizes the conversation through the Messages API and then continues from the returned summary block.

Azure-hosted Foundry offers this beta on fewer models than Foundry hosted on Anthropic. Opus 5.5 is supported there and Opus 5.6 is not listed. The other gaps are Opus 4.7, Opus 4.6, Sonnet 4.6, and the whole Claude Fable and Claude Mythos families. Upgrading in place would put the agent on a model that our platform does not list for the feature.

If we want Opus 5.6 with compaction, a wider list applies on Foundry (hosted on Anthropic) and on Claude Models on Google Cloud, whether Anthropic managed or Google managed. There the Opus range runs through 4.6, 4.7, 4.8, 5, 5.5 and 5.6. The same three platforms cover Claude Sonnet 4.6, Sonnet 5, Sonnet 5.5, Sonnet 5.6 and Claude Haiku 5.5, so our triage service on Sonnet 5.6 could move alongside the agent and keep compacting.

Whichever platform we land on, the feature is still a beta and our requests still need the `compact-2026-09-04` header, including the requests that carry the summary block afterward. A beta header is how Claude Platform grants early access to experimental features and new model capabilities ahead of their inclusion in the standard API.

For future upgrade tickets, please record the target model version, the platform and its hosting variant, and whether that combination supports on-demand compaction.